Making a locally running service reachable from the public internet with ngrok means starting a tunnel, whether the service speaks HTTP or raw TCP such as SSH, RDP or a database. OAuth or a web application firewall (WAF) can be added via Traffic Policy, and that step is optional. In the Ngrok Agent Skills plugin for Claude, the skill that does this work is expose-localhost.